**Where the Covered Models caveat belongs**

*I remember Claude's citations feature carrying a caveat about "Covered Models," and I've been repeating that it limits the HIPAA status. Have I got that right?*

You have the caveat attached to the wrong item. Citations, which give the supporting document passages for Claude's answers in the Messages API, have two data handling statuses. Under HIPAA, the status is simply Eligible, with no qualifier beside it. Under zero data retention, the status is also Eligible, and this is the one followed by the note that restrictions apply to Covered Models.

So when you describe the feature, mention Covered Models alongside zero data retention and state the HIPAA status as Eligible. Both statuses have `/v1/messages` as the applicable endpoint.